**Finding documents and searching documentation with Linear in Claude**

Searching documentation has its own tool, `search_documentation`, in Claude's marketplace plugin for the project management tool Linear. Documents are served by a different pair of tools: `list_documents` for listing them and `get_document` for getting one. The plugin that supplies these three tools, out of 22 in total, is the Linear connector for Claude.